**Q: When I pick a different model in the road trip planner's picker, I get a 400 saying "Agent must be a non-empty Agent ID or agent_reference". The agent ID is definitely there. What gives?**

The message is about the shape of the agent selector. The road trip planner quickstart's model picker uses `agent_with_overrides`, the Claude Managed Agents selector that lets a session override fields such as the agent's model. This 400 means your org's gate for `agent_with_overrides` is not open yet, and a closed gate rejects the selector as an unknown agent shape. The older wording of the same failure is "Extra inputs are not permitted". The quickstart says to use the default model until the org is enrolled in the Managed Agents update.